**Finding a repository's new name after a failed Bundle update**

You don't need to search GitHub when a Claude Tag Bundle update fails because `acme/billing` became `acme/payments`. The `400` response already pairs the old name with the new one, in `error.details.current_names`. Swap the names in your list and resend it. A repository that was transferred to another connected GitHub organization can fail the same way. In the Claude Tag API, a beta available to Claude Enterprise organizations only, this error is `repository_renamed`.